Changing a system prompt, a tool list, or an earlier message that comes before a thinking block, the encrypted record of Claude's reasoning, causes the Messages API to answer with an error unless the developer has chosen to drop the affected blocks. Requests to Claude Mythos 5.2 and Claude Fable 5.2 behave this way from any account. For Claude Haiku 5.5, Claude Sonnet 5.5, Claude Opus 5.5, and Claude Fable 5.1, the account must date from August 31, 2026 (00:00 UTC) or later. The error comes from the preserved thinking check.